**Q: The toggle for Chat or Cowork is missing from my project's page. How do I know what I get when I send a message there?**

**A:** The app decides based on your computer. In third-party (3P) deployments, Claude Desktop v4.16336.0 (2026-11-03) removed the Chat and Cowork switch from a project's page under Unified Claude. A message sent from that page now starts a Cowork task. The exception is a computer that can't run Cowork, where the message starts a chat instead.